**Identifier formats in the Get Workspace example response**

Get Workspace, the beta Claude API endpoint that retrieves one Workspace, shows four identifier fields in its example response. The Workspace `id` starts with `wrkspc_`, `external_key_id` starts with `ekey_`, `user_profile_id` starts with `uprof_`, and `compartment_id` is a UUID with no prefix:

```json
{
  "id": "wrkspc_01AbCdEfGhJkLmNpQrStUvWx",
  "compartment_id": "f8a7b6c5-4d3e-4f1a-8b9c-0d1e2f3a4b5c",
  "external_key_id": "ekey_01SDCCSbTxrXDpWc1phhtcfK",
  "user_profile_id": "uprof_01SDCCSbTxrXDpWc1phhtcfK"
}
```